The fast mode price list for Claude models is given in USD per million tokens (MTok):

| Model | Input | Output |
| --- | --- | --- |
| Claude Fable 5.2 | $16 | $80 |
| Claude Mythos 5.2 | $16 | $80 |
| Claude Opus 5.6 | $8 | $40 |
| Claude Opus 5.5 | $8 | $40 |
| Claude Opus 5 | $10 | $50 |

Fast mode is in research preview for Claude Opus 5. These figures are not the ones to use on Claude Models on Google Cloud (Google managed), where Google Cloud sets fast mode prices.